The `/workspace` volume in the `cma-sandboxes` Helm chart for Claude Managed Agents (beta) outlives the pod it's attached to. A session's pod stops once the session has been idle long enough (30 minutes by default), but the volume remains until the session itself ends. When the next message arrives, a pod starts on that same volume. This works together with session affinity, the chart's rule that every message in a session is sent to that session's sandbox.